**Q: I pass several strings that should halt generation. I assumed I'd have to guess which one triggered. Is there a direct way?**

No guessing is needed. In the Claude Messages API, those strings are stop sequences, passed in the `stop_sequences` request parameter. When Claude emits one, the response's `stop_reason` is `"stop_sequence"`, and a separate response field, also named `stop_sequence`, shows which one fired. In Python:

```python
client = anthropic.Anthropic()
response = client.messages.create(
    model="claude-opus-5-6",
    max_tokens=1024,
    stop_sequences=["END", "STOP"],
    messages=[{"role": "user", "content": "Generate text until you say END"}],
)

if response.stop_reason == "stop_sequence":
    print(response.stop_sequence)
```

Mind the names: the request parameter is plural (`stop_sequences`), while the response field and the stop reason value are singular.